A florist network's developer is adding log lines around a delivery-slot lookup and cannot decide where one lookup starts and stops. The lookup lives on an internal Model Context Protocol (MCP) server, and a worker in the company's self-hosted sandbox relays requests to it.

In Claude Managed Agents (beta), an MCP tool wrapped this way is a custom tool, meaning your own code runs it, and each call has three stages:

1. The agent emits `agent.custom_tool_use`.
2. The worker, inside your sandbox, forwards the call to the server over the MCP session it already holds open. It does so only if the call is allowed.
3. The worker posts `user.custom_tool_result`, which carries the server's response.

The two events mark the start and end of a lookup. The agent waits between them for the matching result.